Wei is writing the startup code for a new app that support agents will open inside Zoom Contact Center. He is unsure what the app should do first when it loads so that it knows which customer conversation is on screen and notices when that changes.

The Zoom plugin's guide "Contact Center App Lifecycle and Context Switching," in Anthropic's knowledge-work-plugins repository, gives a recommended pattern whose first three steps cover this. First, configure the SDK with engagement capabilities. Second, query the initial context and status. Third, subscribe to engagement context and status change events.

The guide's reasoning is that agents can switch between active engagements while the app instance may stay alive. The query gives Wei's app its starting point, and the subscriptions let it follow later changes. Timing matters too: the guide lists subscribing late, after user interaction starts, as a failure mode.